Two requests reach a university's IT security office on the same day. One agent would read incoming email from outside senders; the other would read nothing an attacker could plausibly write or alter. The reviewer wants to know which one can be approved faster. The first question in Anthropic's four-question agent risk framework, set out by Deputy CISO Jason Clinton, settles it: what untrusted content does the agent ingest? Untrusted means anything an attacker could plausibly write or alter, including outside email, the open web, third-party documents or public repositories. The email agent clearly ingests such content. If the answer for the second agent is "nothing," Clinton says the agent-specific risk is near zero and the reviewer should move quickly.